A fund finance team deciding where to apply Claude first has two suggested entry points: closing the books at month end, and calculating a shadow net asset value (NAV) to compare with the NAV that the fund's administrator reports. Both are described as good places to start in "The AI investment firm", Anthropic's guide, in its coverage of back-office fund finance and treasury.